Giving Claude an image or a document by its URL doesn't work when the request goes to Claude in Amazon Bedrock through the `bedrock-mantle` endpoint. Supplying input through the Files API doesn't work on that endpoint either. Anyone moving a Messages API application onto `bedrock-mantle` should check its requests for both kinds of input, since URL sources and the Files API are the input sources this endpoint lacks.